A learner who wants help setting up a project, answers that have been reviewed and a way to reach a human teacher can find all three named in one Claude marketplace listing. They are offered alongside a personal learning path and practical lessons on subjects such as agents, Codex and MCP. The plugin whose listing names this project scaffolding, these reviewed answers and these teacher requests is AI School by MakeBox.